**Troubleshooting: Inference hooks in the Compliance API settings response**

Inference hooks inspect an organization's prompts by asking the organization's own endpoint for a verdict. The Compliance API reports their state in the `inference_hooks_configuration` entry returned by `GET /v1/compliance/organizations/{organization_id}/settings`.

**The entry is missing from the response.** It appears only while `inference_hooks_enabled` is true and an endpoint has been saved. If either condition fails, the entry is absent, and in that case no prompt is inspected.

**`enabled` is true, but prompts are not inspected.** The `enabled` field says only that the organization's endpoint is asked for verdicts. Prompts are inspected only while `validate_prompts` is also true. Roles excluded from inspection are another possible cause, and this response does not reflect them.

**`enabled` is false although nobody turned it off.** Look at `circuit_breaker_tripped`. It is true when repeated endpoint failures have paused calls to the endpoint, and `enabled` reads false for as long as the breaker is tripped. During that time, each prompt that would be inspected is handled as one that got no verdict. The `fail_mode` field shows what that means: `fail_open` allows such a request and `fail_closed` blocks it, except that nothing is blocked while `shadow_mode` is true.

**A denied request shows text that no administrator wrote.** When `deny_message_enabled` is true, the blocked prompt message is turned on, and it is added to the error shown for a denied request. The text is the administrator's message, or a default when none is configured.

**The endpoint address or message text cannot be found.** This is by design. The response never includes the endpoint address, request headers, signing secret or blocked prompt message.